# Design note: a Claude Desktop LLM gateway in front of Amazon Bedrock

On a Claude Desktop LLM gateway deployment, the model provider reviews Claude's actions in Auto mode by default and returns a decision, called a verdict, for each one. The gateway must carry that review in both directions.

**Upstream API.** Bedrock's Converse API doesn't pass the review through. The gateway has two usable routes: the InvokeModel format, or an endpoint implementing the Anthropic Messages API, such as Amazon Bedrock Mantle.

**Beta values on InvokeModel.** Bedrock takes beta values from the `anthropic_beta` body field rather than the `anthropic-beta` header. Whenever the header holds `dangerous-tool-use-2026-09-03` or `dangerous-tool-use-2026-10-15`, the gateway must put that value into `anthropic_beta`.

**Symptoms.** Failures surface in Claude Desktop's diagnostic report, on lines whose `event` is `cli_api_auto_mode_server_check`:

- `no_verdict` with `other_tool_use_ids`: verdicts arrived under IDs matching none of the response's actions. Return the provider's `tool_use` IDs unchanged.
- `no_verdict` with `server_no_result`: no result arrived, because part of the review was dropped or the provider returned none. Compare upstream and client traffic with what must pass through: the beta value, the `safeguards` request field, the `safeguard_results` response field, and the IDs.
- `not_requested` with `beta_rejected`: an earlier review request got a `400`, `403`, `422`, `500`, or `502`, so the session stopped asking. Gateway logs show who refused. A refusing gateway must accept both `dangerous-tool-use` values and `safeguards`.

When the provider refused, or the gateway dropped nothing, follow the `server_unsupported` remedy: use a provider and model that run the review. Until Claude Code's built-in safety check ends on February 16, 2027, turning off **Server-side Auto mode checks** for now is also possible.